**`tool_addition` carrying a definition**

`tool_addition` is something a harness appends to a Claude API conversation. Under the beta `inline-tools-2026-09-15`, it can carry a new tool definition. Since the definition arrives at the end of the history and nothing earlier is rewritten, the preserved-thinking prefix check, which requires unchanged content before each replayed `thinking` block, still passes on models such as Claude Fable 5.1. This form depends on the beta.